Unchanged Ruby code that begins returning 401 from the Claude API may simply have outlived its token. This happens when credentials come from `ant auth login` and the `anthropic` gem is in use, at least up to version 2.22.0, because the gem does no renewal of its own. Run `ant auth status` and compare the `expires` value with the current time. If it lies in the past, keep the sign-in, skip the API key, and renew with `ant models list`.